**Worked example: asking Claude about past calls with Tactiq**

Consider a project manager whose calls are spread over several services: team check-ins on Google Meet, supplier calls on Zoom and client reviews on Microsoft Teams. All three are platforms covered by Tactiq, a plugin in the Claude marketplace for searching, reading and summarising meeting transcripts and summaries from within Claude.

According to Tactiq's listing, the plugin turns meetings into context, that is, material Claude can consult when it answers. The listing names three kinds of question, and the manager's needs fit each of them.

1. **What was decided.** The manager asks, "What did we decide about the launch date?"
2. **Who the user spoke with.** A follow-up might be, "Who did I speak with about the supplier contract?"
3. **What has come up across any call.** For a wider view, the manager asks, "What has come up about onboarding across my calls?"

The third question is not tied to a single meeting. The listing claims that reach explicitly, describing the user's entire meeting history as answerable.

The plugin supplies Claude with nine tools for working with meetings:

- `search_meetings`
- `list_recent_meetings`
- `get_meeting`
- `get_transcript`
- `get_transcript_excerpts`
- `expand_transcript_excerpt`
- `list_meeting_artifacts`
- `get_meeting_artifact`
- `get_generation_status`